Priya runs platform operations at a logistics firm. She wants a Go provisioning script that registers where the organization's telemetry should go and then prints everything already registered.

Anthropic's Go SDK (anthropic-sdk-go) covers both jobs under `client.Organization.TelemetryDestinations`. The `New` method creates a telemetry destination. It takes a context and an `anthropic.OrganizationTelemetryDestinationNewParams` body, calls POST /v1/organizations/telemetry_destinations, and returns `(*anthropic.TelemetryDestination, error)`. The `List` method calls GET on that same path, takes an `anthropic.OrganizationTelemetryDestinationListParams` query, and returns `*pagination.PageCursor[anthropic.TelemetryDestination]` along with an error.

```go
// body is an anthropic.OrganizationTelemetryDestinationNewParams
dest, err := client.Organization.TelemetryDestinations.New(ctx, body)

// query is an anthropic.OrganizationTelemetryDestinationListParams
page, err := client.Organization.TelemetryDestinations.List(ctx, query)
```

Priya's script gets one destination back from the first call and a page of destinations from the second.